**An inherited script that no longer gets replies**

You take over a script written years ago for the Claude API, and each request it sends fails. Look at the model ID. If it reads `claude-instant-1.2`, `claude-instant-1.1` or `claude-instant-1.0`, the script is calling a Claude Instant model, and those were retired on Anthropic-operated platforms on November 6, 2024. Change the string to the replacement that Anthropic recommends:

```diff
- claude-instant-1.2
+ claude-haiku-4-5-20251001
```

The other two Instant IDs take the same substitution. Test the script's tasks against the replacement model to measure how it performs.